**Q: Is the Client ID the only thing a Claude API federation rule can check on an Okta token? I need tighter conditions than that.**

A: No. Custom claims give you finer-grained scoping. A claim is a named value inside the JWT that Okta issues, and using your own takes one step on each side.

In Okta, open your custom authorization server's **Claims** tab and add the claim to the access token. In the Anthropic federation rule, match that claim using either the rule's `claims` map or a `condition` written in Common Expression Language (CEL).

Whichever you pick, keep the `match` block at the narrowest scope that fits. With Okta Workload Identity Federation, every service app on an authorization server shares one issuer, and a rule that omits `subject_prefix` matches all of them.